**Q: I saw `is_interrupt` in the Claude Code failure hook payload, so I figured I could use it to detect when I cancel a running tool. My hook never fires on cancel, though. What am I missing?**

Cancelling a running tool doesn't fire `PostToolUseFailure` at all. In that case the tool result carries the interruption message, and your hook isn't called, so this field can't detect cancellations.

What `is_interrupt` does tell you is how a failure arrived. It is an optional boolean in the `PostToolUseFailure` input, and it is true when the failure reached Claude Code as an abort rather than as an error that the tool itself reported. Because the field is optional, write your handler to cope with payloads that omit it.